# Glossary: five names you meet when adopting Claude Fable 5.2

**Prefix check.** A validation that each Messages API request to `claude-fable-5-2` goes through. Every `thinking` block is valid only against the `system` prompt, `tools` and messages that came before it. If one of those has changed and the block is sent back, the request gets a 400 error, and resending the same body gets the error again. Code that builds `messages` itself passes by only appending to history and freezing `system` and `tools` for the session.

**`prefix_mismatch_behavior`.** The setting that decides what follows a failed prefix check. Its default, `"error"`, suits production code where a mismatch can only mean a bug. The value `"drop_block"` discards the affected blocks and continues without their reasoning; it requires the `thinking-binding-controls-2026-08-01` beta header. Dropping blocks can raise output tokens, so `"drop_block"` is a stopgap while the edit gets fixed.

**`input_transformations`.** A list, available with that same beta header, that records each thinking block the API dropped when a conversation moved from Claude Fable 5.2 to a model unable to read it. Each such entry carries `reason: "model_binding_mismatch"`.

**Advisor.** The second model in the advisor tool (beta), paired with the executor, the model that handles the request. A Claude Opus 5.5 executor accepts several advisors, among them Claude Opus 5.5 and Claude Fable 5.1. A Claude Fable 5.2 executor takes only `claude-fable-5-2` or `claude-mythos-5-2` as the advisor's `model`; any other value returns a 400 error.

**`computer_toolset_20260801`.** The computer use toolset to declare on Claude Fable 5.2. It replaces the `tools` entry of type `computer_20251124`, which Claude Fable 5 accepts with its beta header and Claude Fable 5.2 rejects with a 400 error on every platform other than Amazon Bedrock.